**Claude Desktop forgets everything at each Windows sign-in on VDI**

Users on a non-persistent Windows virtual desktop may report that Claude Desktop asks for their Claude account every time, that their local and SSH sessions have vanished from the list, and that SSH connections they added themselves need entering again. A task left running on a remote machine can't be rejoined either. These are the effects of not persisting Desktop's data folders under `%LOCALAPPDATA%`: `Claude-Data`, `Claude-3p` and `Packages\Claude_pzs8sxrjxfjjc`.